Measure first, then send: a program on the Claude API can learn the token count of a message before Claude receives it, so that costs and rate limits stay manageable. The conversational exchange with Claude then follows as its own request.

```
POST /v1/messages/count_tokens
POST /v1/messages
```

The measuring request on the first line goes to the Token Counting API, and the conversational request on the second line goes to the Messages API.